**Walk me through it: in a two-level Claude ticket classifier, where would a refund ticket go?**

Take an example hierarchy on the Claude API. The top-level classifier sorts every support ticket into one of three broad categories: "Technical Issues," "Billing Questions" or "General Inquiries." A refund ticket belongs under Billing Questions. That category has its own sub-classifier, which chooses among Invoice Clarification, Payment Processing and Refund Requests, so the ticket ends at Refund Requests.

The other two branches work the same way. Technical Issues refines into intents such as Software Installation, Hardware Troubleshooting and Network Connectivity. General Inquiries refines into intents such as Product Information, Order Status and Partnership Opportunities. Since multiple classifiers can increase latency, Anthropic recommends the fastest model, Haiku, such as `claude-haiku-5-5`.